**The life of one custom tool call under `auto`**

A custom tool in Claude Managed Agents (beta) is a tool that your application runs itself. This passage follows a single call to one, using the Python SDK.

*Preparation.* Two things happen before any policy is set. The application is changed to act on each call's outcome, since it could otherwise run calls that were denied or are waiting for approval. The SDK is updated to the latest version, since older tool runners and environment workers can run denied calls too.

*Definition.* The policy goes in the tool's own `permission_policy` field:

```python
agent = client.beta.agents.create(
    name="Support Agent",
    model="claude-opus-5-6",
    tools=[
        {
            "type": "custom",
            "name": "add_ticket_note",
            "description": "Add an internal note to one support ticket and return the note ID.",
            "input_schema": {
                "type": "object",
                "properties": {
                    "ticket_id": {"type": "string", "description": "The ticket ID"},
                    "note": {"type": "string", "description": "The text of the note"},
                },
                "required": ["ticket_id", "note"],
            },
            "permission_policy": {"type": "auto"},
        },
    ],
)
```

*Evaluation.* The agent calls `add_ticket_note`. With `auto`, the server relies on the name and description, which is why this description states what changes: one ticket gains an internal note. The server may allow the call or deny it. It may also reach no determination, and then the call evaluates to `ask` and waits, as it would under `always_ask`.

*Approval.* Take the `ask` case. The session emits an `agent.custom_tool_use` event, a reviewer reads the proposed note, and the application sends a `user.tool_confirmation` with `result` set to `"allow"`.

*Execution.* No note exists yet. The confirmation grants permission only; the application must now run the tool and send its result back to the session.